**Q: For orgs leaving our parent organization, I moved my Claude Compliance API code entirely to `detached_organization_uuid`. Now older events show blanks. Did I pick the wrong field?**

You picked the right one. The `parent_organization_child_detached` activity in `GET /v1/compliance/activities` records that an organization was detached from its parent organization, and `parent_organization_id` names the parent it left. For the detached organization itself, `detached_organization_uuid` replaces the deprecated `detached_organization_id` (values like "org_01HX..."). The blanks appear because the UUID field is not set on events recorded before it existed. Keep the deprecated field as a fallback for those older records. In Python, with `activity` as one parsed event:

```python
detached = activity.get("detached_organization_uuid") or activity["detached_organization_id"]
```